**Why a sample email client stays on your own computer**

Plain text email credentials in environment variables, no authentication, no support for multiple users, and a design that does not target production security standards: these are the reasons one of Anthropic's sample applications carries a security warning. The application is the Email Agent Demo, an email client built with Claude and the Claude Code SDK, and the only place it should run is locally, on the user's personal machine.